"MCP Grouping Convention v0.1" is an entry on the work agenda of the MCP Progressive Disclosure Working Group. Its status is Proposed, and its champion is still to be determined. The item describes a documented pattern for grouping Model Context Protocol primitives, meaning tools, resources, prompts and tasks. It would be a pattern only and not a spec.